**My understanding is that the Juniper Square plugin for Claude can load a Preqin export into our CRM without doubling up on people we already have. Correct?**

Correct. That is the job of `contact-import`, one of the skills in the Juniper Square plugin on the Claude marketplace. Its listing says it imports a list of people into the Juniper Square CRM without creating duplicates, and that it matches every row against the existing contacts. A Preqin export is one of five inputs that the listing names. The other four are a conference list, a CSV, a spreadsheet and a pasted table, so a list that you have copied from elsewhere can go in as well as a file.